"Why do I get a `400` before I've even started a session?" asks a developer who is porting a podcast-transcript cleanup tool to the company's own server. The failing step is the one that asks for a place for the agent to run its work, copied unchanged from the version that used hosted Claude Managed Agents.

That step creates a cloud environment, and cloud environments aren't available on a self-hosted Claude Managed Agents server. Creating one there returns a `400` error.

The replacement has two parts. First, create an environment of the `self_hosted` kind. Second, deploy workers for that environment; workers poll the environment for work. The second part matters because a session on a self-hosted server starts even when no worker exists, then stalls with no error at the first call that needs one.